**Q: Which CORS headers does MCP Inspector test on a Server Card?**

The **Server Card Hosting Checks** report in the web client (Inspector 2.21.0 and later) tests CORS for a Server Card, the JSON document describing a remote MCP server, in three groups:

- **CORS preflight** sends an `OPTIONS` request with an `Origin` and checks Status, `Allow-Origin`, `Allow-Methods` and `Allow-Headers`.
- **CORS on GET** sends a `GET` with an `Origin` and checks `Allow-Origin`, plus `Expose-Headers` including `ETag`.
- **CORS (this browser)** makes a real `fetch` from the Inspector page to see whether the card is readable and whether the page can read its `ETag`.

A missing CORS header is graded as a failure.